**Q: My understanding is that the Design plugin for Claude also writes interface text, like error messages, and doesn't only deal with visuals. Have I got that right?**

Yes. UX writing is among the uses that the Claude Marketplace listing shows for the Design plugin. The listing illustrates it with this prompt:

"Write microcopy for our checkout flow error states"

Microcopy means the short pieces of text in an interface, and in this example it is the wording a shopper sees when something goes wrong during checkout. The sample names both the flow (checkout) and the kind of state (errors) that the copy is for.